A hiking app's event parser assumes that every streamed block from the Claude API is text or a call to one of the app's own tools. Once Claude started looking up tools in a large catalog, unfamiliar blocks appeared.

They come from the tool search tool, whose activity arrives in the stream in this order:

1. A `content_block_start` opens a `server_tool_use` block with a `srvtoolu_...` ID and a name such as `tool_search_tool_regex`.
2. `content_block_delta` events of type `input_json_delta` carry the search input, such as `{"pattern":"weather"}`.
3. The stream pauses while the search runs.
4. Another `content_block_start` delivers the results:

```sse
event: content_block_start
data: {"type": "content_block_start", "index": 2, "content_block": {"type": "tool_search_tool_result", "tool_use_id": "srvtoolu_xyz789", "content": {"type": "tool_search_tool_search_result", "tool_references": [{"type": "tool_reference", "tool_name": "get_weather"}]}}}
```

The `tool_references` array lists the discovered tools, and Claude continues with them. The parser should accept both block types and never send a `tool_result` for the `srvtoolu_...` ID, because the API rejects that request.